**Troubleshooting: a 400 error after adding `inference_geo` to a Claude API request**

*Symptom.* A Messages API call to `POST /v1/messages` worked until `inference_geo`, the parameter that selects where model inference runs, was added. Now the API returns a 400 error.

*Cause 1: the model is too old.* Support for the parameter begins with Claude 4.6. Any earlier model rejects a request that carries it. Either move to a Claude 4.6 or later model, such as `claude-sonnet-4-6` or `claude-opus-5-6`, or drop the parameter.

*Cause 2: the workspace does not allow that geo.* A workspace has a setting named `allowed_inference_geos`, which lists the inference geos that it may use. Asking for a value outside the list also produces a 400. If the list holds only `"us"`, for instance, a request for `"global"` fails.

*Fixes for cause 2.* You can request a geo that is on the list. You can also omit the parameter, in which case the workspace's `default_inference_geo` applies, and that default has to be one of the allowed geos. The third option is to change the list in the Claude Console:

1. Open the Data residency page at `platform.claude.com/data-controls/residency`. If the **Data controls** page appears, look for its **Data residency** section.
2. Choose the workspace in the dropdown next to the **Data residency** heading.
3. Under **Inference geo**, adjust the **Allowed** and **Default** dropdowns.
4. Click **Save** and then **Confirm**.

*If the dropdowns are absent or disabled,* your role might not permit the edit. An organization admin can make the change for you.